Jonas, a field sales rep, asks Claude in Slack to summarize a thread. Before the summary, a message appears that begins "This channel is open to more than one Slack workspace, so Claude uses your organization's default settings here, not workspace- or channel-specific ones." He forwards it to IT as an error.

Nothing is broken. In Claude Tag this message is a notice and not a refusal: Claude posts it in the thread and then answers the request. It appears when the channel is shared across more than one Slack workspace and each of those workspaces belongs to Jonas's Claude organization. Claude works there with the access and settings on the admin console's **Slack** page. Similar-looking messages about unverified guests or several Claude workspaces are refusals, so the exact text matters.